**Q: To attach a workspace to a telemetry destination with Anthropic's TypeScript SDK, I wrote `workspaces.add(destinationID, { ...params })`, following the order in the URL. A colleague says that's backwards. Who's right?**

Your colleague is. In the Anthropic TypeScript SDK, `add` and `remove` on `client.organization.telemetryDestinations.workspaces` both take the workspace ID, not the destination ID, as the first argument:

```ts
await client.organization.telemetryDestinations.workspaces.add(
  workspaceID,
  { ...params },
);
await client.organization.telemetryDestinations.workspaces.remove(
  workspaceID,
  { ...params },
);
```

`add` sends POST /v1/organizations/telemetry_destinations/{destination_id}/workspaces/{workspace_id} and returns a `TelemetryDestinationWorkspace`. `remove` sends DELETE to the same path and returns a `DeletedTelemetryDestinationWorkspace`. The positional argument matches the last ID in that path. Only `workspaces.list` starts with the destination ID.